A pricing decision was settled somewhere in a long chat thread last quarter, and a strategy associate now can't recall why. Alice Fong, who works in corporate finance and strategy at Anthropic, keeps such decisions within reach using Claude Cowork. In her May 2026 article she says it works because it sees the same context she does: documents, local files, email and Slack, with Google Workspace and Slack connectors pulling in decisions and reasoning. When she finds a document that matters, she commits it to project memory. When a long cross-functional thread reaches a decision, she has Claude extract the conclusion and the reasoning, so both are on hand the next time the topic comes up in a board cycle.